**Trying to set `workflows.max_live_threads_per_run` to 500 on self-hosted Claude Managed Agents with the memory store. Is that in range?**

It's out of range for that backend. The ceilings on the dynamic workflow limits depend on `store.backend`:

| Setting | Maximum with `memory` | Maximum with `postgres` |
| --- | --- | --- |
| `workflows.max_agents_per_run` | `2000` | `10000` |
| `workflows.max_live_threads_per_run` | `128` | `2000` |
| `workflows.max_live_threads` | `128` | `2000` |

All three have a minimum of `1`. On the memory store, one run can have at most 128 agents at once, so 500 requires `store.backend: postgres`. If you switch, raise `workflows.max_live_threads` too. It caps the agents that all of one session's runs have at once, and its default of `128` is below your target.